**Describing a shared file or dataset to MCP clients**

A Model Context Protocol (MCP) server that shares a file can give clients a display name in `title`, explanatory text in `description`, and images for user interfaces in the `icons` array. It can also state the MIME type in `mimeType`, the byte count in `size`, and usage hints in `annotations`. All of those may be left out, which leaves the unique identifier `uri` and the `name`:

```json
{
  "uri": "file:///project/README.md",
  "name": "README.md"
}
```

These eight fields form the resource definition in specification version 2026-07-28.